**`client.beta.messages.tool_runner()`**

`client.beta.messages.tool_runner()` is a method of the Anthropic Python SDK that automatically calls tools defined with `@beta_tool()`. It returns a `BetaToolRunner`, which is an iterator: every iteration yields a new `BetaMessage` produced by an API call. In this example, `sum` is a function decorated with `@beta_tool` that adds two integers.

```python
runner = client.beta.messages.tool_runner(
    max_tokens=1024,
    model="claude-sonnet-5-6",
    tools=[sum],
    messages=[{"role": "user", "content": "What is 9 + 10?"}],
)
for message in runner:
    rich.print(message)
```